A design teacher named Oluwaseun wants a short checklist for judging his students' code-drawn pictures, one that goes beyond "I like it."

He can borrow the five craftsmanship criteria in the algorithmic-art skill, the instructions in the anthropics/skills repository that guide Claude when it makes generative art with p5.js:

- **Balance**: complexity without visual noise, and order without rigidity.
- **Color Harmony**: thoughtful palettes, not random RGB values.
- **Composition**: visual hierarchy and flow kept even in randomness.
- **Performance**: smooth execution, optimized for real time if the piece is animated.
- **Reproducibility**: the same seed always produces identical output.

A seed is the number that fixes the random choices, set in p5.js with `randomSeed(seed)` and `noiseSeed(seed)`. The last criterion is easy to test: run the piece twice with one seed and compare. The real-time part of Performance applies only to animated work.